Up to 5 minutes, by default, is how long a signed JWT naming an agent can remain usable after an operator stops that agent's tokens on a self-hosted Claude Managed Agents server. Archiving the agent halts further tokens, and so does taking the MCP server entry out of the agent. A token the server sent beforehand, however, stays valid until it expires. The claim that sets this end point in each agent identity token is `exp`.